Workload Identity Federation is the authentication method that the Anthropic Terraform provider should use on the Claude API whenever a pipeline or other automation runs Terraform. It relies on a service account, an issuer and a rule, which let the job exchange its identity token for access. It is not the recommended path for a person working by hand, who should use a profile created by `ant auth login`. In either case, check which credential scope your resources need before setting anything up.